**How long to wait after publishing the TXT record for Claude**

Ten minutes is the wait to allow after adding the DNS TXT record that verifies a domain for Claude single sign-on (SSO), although global propagation of DNS changes can need 24-48 hours. To have Claude look at DNS again while the status reads "Pending," click "Refresh." A re-check succeeds only when the published record is an exact match for the expected value, and success is shown by a green "Verified" badge.